**Q: I'm a regular member of an Enterprise organization. Network secrets on cloud environments are read-only for me, aren't they?**

That was the earlier behavior. Claude Code 2.1.316, released October 31, 2026, changed network secrets for cloud sessions so that Enterprise members can add and delete them, instead of only viewing them. There is a boundary to note: the change applied to a member's own cloud environments. On an environment that is yours, you can add a network secret or delete one yourself. The change was described for Enterprise members and named two actions, adding and deleting.